**I got `the hook did not finish` on a call that wasn't part of any JavaScript. I thought that error only applied to calls from code?**

It isn't limited to those. With Code Mode, Claude Code's experimental feature where Claude writes JavaScript to make tool calls, you can see this error on calls outside code too, once Claude has run code. The message means your `PreToolUse` hook produced no decision, so the call was refused. There are two causes: the hook timed out, or it is an agent hook that ended without a decision. Raising the hook's `timeout` or setting `"onFailure": "continue"` on a `command` or `http` hook addresses it, and an agent hook that keeps producing it should become a `command` hook.